The prefixes `slab/` and `safeguards-data/slab/` are the places to watch in a customer-owned Amazon S3 bucket used with Enterprise Frontier Safeguards (EFS, in beta). Look for new objects there while you send requests, because that is how a failure gets noticed. Don't wait for a failure email, and don't trust the bucket's status alone. One case reads differently: if you selected the storage destination for a workspace in the last few hours and nothing has arrived, the change might not have taken effect.